# Bug report walkthrough: a shortened Go message overwrote the original

**Setting.** A service uses the Claude Go SDK and moves from v1 to v2, the version that sends API version `2026-10-21`. It keeps a conversation history and sometimes sends a shortened copy of a user message.

**Symptom.** After the upgrade, the stored history contains the shortened content too.

```go
duplicate := original
duplicate.OfUser.Content = shortBlocks
```

**Cause.** In v2, `MessageParam` is a union of pointers: `OfUser` (`*UserMessageParam`), `OfAssistant` (`*AssistantMessageParam`) and `OfSystem` (`*SystemMessageParam`). Copying the union copies the pointer, so both values refer to one message. In v1, setting `duplicate.Content` touched the copy alone.

**Fix.** Build a separate message:

```go
duplicate := anthropic.MessageParam{OfUser: &anthropic.UserMessageParam{
	Content: shortBlocks,
}}
```

**Ruled out along the way**

- *The constructors.* `NewUserMessage`, `NewAssistantMessage`, `NewBetaUserMessage`, and `ToParam` on `Message` and `BetaMessage` behave as they did in v1.
- *The wire format.* The union serializes to the same JSON as the old struct. The one difference is the order of the keys in a beta system message.
- *The role check.* The team had already rewritten `message.Role == anthropic.MessageParamRoleUser` as `message.OfUser != nil`, because `MessageParamRole`, `BetaMessageParamRole` and their constants no longer exist.

**Follow-up items.** A log line calls `message.GetRole()`, which returns a pointer to a `string` and gives `nil` for a union with no field set, so it needs a `nil` check before dereferencing. The service also calls `mcp.ToMessage`. That function copied any role in v1, but v2 returns an `*mcp.UnsupportedValueError` unless the role is `user` or `assistant`, so the caller has to handle that error.